**Q: Before Claude touches my Model.xafml, a particular Dx Xaf skill is supposed to be loaded first, correct?**

Correct. In the Dx Xaf plugin for DevExpress XAF (eXpressApp Framework), listed in the Claude marketplace, that skill is devexpress-xaf-application-model. Its description says to load it first, before reading or editing any .xafml file, so the instruction applies to reading as well as to making changes. The skill's purpose is to change or explain the XAF Application Model, meaning the .xafml files that the Model Editor edits. Two of those files are named in the description: Model.DesignedDiffs.xafml and Model.xafml.